Subagents, vaults and memory are examples of production features on Anthropic's Managed Agents platform, and one Code with Claude session promises a roadmap to them. According to its description, attendees will also come away with the mental model for the server-side loop and with an incident-investigator agent that runs. These takeaways are promised by the session called "Ship your first Managed Agent".